**Q: Several of us edit our Claude Managed Agents configs, and we'd like them tracked in version control like the rest of our project. Is there a recommended workflow?**

Yes. The recommended approach is to define your agents and environments as version-controlled files, then sync them with `ant apply`, a command of the `ant` CLI. An agent is the persisted configuration of model, system prompt and tools, and an environment is the template for provisioning the container where tools execute. Both are relatively static, which suits them to living in files. You can run `ant apply` by hand after an edit, or run it from CI. Files synced this way are the preferred setup for anything a human maintains.